**Our production servers are migrating from `198.51.100.0/24` to `203.0.113.0/24`. I was going to swap old for new in one Claude IP allowlist update. Fine?**

Hold off, because this case is handled differently. The usual routine for the IP allowlist Admin API (beta) is to read the list and then send the full replacement. When the range you're replacing is currently in use, Anthropic directs you to a separate procedure, titled "If you move traffic to a new range", instead of those ordinary steps.

Consider what your single swap would do: `198.51.100.0/24` is removed as soon as it's left out of the write, even though servers still send from it, and changes can take up to 15 minutes to reach traffic (longer for some Claude Enterprise connections).